A Claude Team or Enterprise administrator who used a page called History in Organization settings will no longer see that label once the new menu is in place. The page is still there, provided the organization has it. Opening the Spend section shows it under a different title, Billing history, in the same group as the Billing and Usage pages.